The `type` field in the response of the Claude API's Delete Workspace Member endpoint states the deleted object type. For Workspace Members it has a single possible value, `"workspace_member_deleted"`. The field sits beside `user_id` and `workspace_id` in the object returned by `DELETE /v1/organizations/workspaces/{workspace_id}/members/{user_id}`, the call that removes a user's membership in a workspace.